The Usage and Cost Analytics API's usage endpoint is the token counterpart of the cost request. It accepts the same parameters, so the dates and the group-by values for project or project tag carry over unchanged. Each row has `usage` where a cost row has `cost`. One request can cover up to 31 days. Grouping by project or project tag is in beta and limited to Claude Enterprise organizations with access to project tags.